Tomás had barely used Claude all week, so he was puzzled when, at the architecture firm where he drafts specifications, it told him: "You've reached your team's shared weekly usage limit." He assumed his account had been mixed up with a colleague's.

No mix-up is needed to explain it. That message, and its counterpart "You've reached your team's shared daily usage limit," means his Claude Team plan has a limit on the total usage of the whole team. The shared limit is separate from each member's own limits, so a member can run into it while still having personal usage left.

The words "team's shared" tell Tomás which limit was hit. His own remaining allowance doesn't get him past it: he continues on usage credits if they are turned on, and otherwise waits for the reset.